**Questions and answers on running Claude Managed Agents in a customer-controlled environment**

*Does a self-hosted sandbox move the entire agent off Anthropic's systems?*
No. The feature, announced in public beta at Code w/ Claude London 2026, relocates tool execution to an environment the customer configures. Orchestration, context management and error recovery belong to the agent loop, which continues to run on Anthropic's infrastructure.

*Must the customer operate its own servers?*
That is one of two options. The sandbox can run on the customer's infrastructure, or with a managed provider such as Vercel, Modal, Daytona or Cloudflare.

*What does the customer control?*
Anthropic says that the customer's security tooling, audit logging and network policies apply. For compute-heavy work, the runtime image and the compute sizing are the customer's to set.

*Where do files and repositories go?*
They don't leave the customer's perimeter.

*Was anyone using this early on?*
Anthropic's recap of May 26, 2026 named Amplitude, Clay and Rogo among the teams already building on Managed Agents with self-hosted sandboxes.

*How does an agent connect to private services?*
A separate capability covers that. MCP tunnels link agents to Model Context Protocol (MCP) servers inside a private network. They work with both Managed Agents and the Messages API.

*Who administers MCP tunnels, and how is access obtained?*
Organization admins manage them from the Claude Console. They were announced as a research preview, with access by request.